A mystery-dinner script writer needs long output and careful plotting, so its developer raises every token number in the Claude API request. The call is rejected as invalid.

Two token-limit mistakes produce HTTP 400 validation errors. The first is a `max_tokens` value above the model's limit, fixed by lowering it. The second arises in extended thinking when `budget_tokens` is equal to or greater than `max_tokens`. The budget must be strictly smaller, as with these illustrative numbers:

```json
{
  "max_tokens": 6000,
  "thinking": { "type": "enabled", "budget_tokens": 4000 }
}
```

That `thinking` form is removed on Claude Opus 5.6, Claude Sonnet 5.6, Claude Opus 5.5, Claude Opus 5, Fable 5/5.1/5.2, Opus 4.8 and Opus 4.7, where sending it returns 400. On those models, use `thinking: {type: "adaptive"}`.